Claude Opus 4.6 is the model Postman selected as the default choice in Agent Mode, its AI assistant for automating API workflows. The selection followed an evaluation by Postman, which showed Opus 4.6 to be the best-performing model for development and coding tasks. Anthropic's customer case study on Postman records both the decision and this reason for it.